**Q: I've shipped plenty of Android apps but never with Zoom Contact Center. Are there firm lifecycle rules about where to set the SDK up and what to clean up?**

There are two, and the Zoom plugin's `contact-center/android` skill in anthropics/knowledge-work-plugins lists both among its "Hard Guardrails" for the Zoom Contact Center SDK for Android.

The first concerns startup: initialize the SDK in `Application.onCreate`. The second concerns shutdown: release services on teardown. The SDK's channel services include the chat service obtained through `getZoomCCChatService()` and the video service obtained through `getZoomCCVideoService()`.

The skill also links to a supporting file on the SDK lifecycle, concepts/sdk-lifecycle.md, and its description names service lifecycle as one of the areas that it covers.